The backend of a ferry-schedule chatbot is written in Java, and the team wants the process that runs agent jobs on their server to load the bot's saved route notes as well. Which program should that process be?

For Claude Managed Agents (beta) on a self-hosted environment, that process is called the worker, and it is responsible for downloading memory stores into the sandbox and syncing changes back. Two kinds of worker can mount memory stores:

- The `ant` CLI, version 1.33.0 or later.
- `EnvironmentWorker`, from the Python, TypeScript, or Go SDK.

Java is not among those three SDKs, so the team either runs the `ant` CLI as the worker or writes that one component in Python, TypeScript, or Go. If an `ant` CLI is already installed on the server, they should confirm that it is at least 1.33.0.